The User profiles list in the Claude Console gives each profile three figures over the last 28 days: **Requests**, **Tokens** and **Your spend**. App owners use it to follow customers in Claude Platform OAuth linked billing (beta). Clicking a profile opens its own usage view, which covers the last 7, 28 or 90 days. None of these numbers is live. They refresh about once an hour, and a request can take a few hours to appear.